An alert rule that matches `warn` has never fired for Lucia, an on-call engineer at a media company, even though she has seen warnings from the gateway. She also notices that some JSON lines have no level at all.

Both symptoms follow from how Claude apps gateway formats its output when `CLAUDE_GATEWAY_LOG_FORMAT=json` is set (Claude Code v2.1.319 or later on the gateway server). In operational log lines, `severity` is the log level in capitals, and `warn` is written as `WARNING`. Lucia's rule needs to match `WARNING`.

The lines without a level are audit events, the gateway's records of security-relevant events. They also go to stderr, and the JSON format setting doesn't change them. They carry `ts` and `evt`, and no `severity`, so her parser can tell the two streams apart by those fields.